**Am I right that the Week 1 plan from Anthropic's HR `/onboarding` skill already gives the new person some real work, not just training and reading?**

Yes, a first small task or project is assigned during Week 1. It is one of six items on the Week 1 checklist in the output template of `/onboarding`, a skill in the `human-resources` plugin of Anthropic's anthropics/knowledge-work-plugins repository. The new hire also completes required compliance training, reads key documentation listed for the role, holds a 1:1 with each team member, shadows key meetings, and has an end-of-week check-in with the manager. The task is described as small, and the skill's tips place the start of deep work in Week 2.